**Q: What kinds of missing pieces does job-post-builder flag in existing hiring docs? Examples?**

The job-post-builder skill in Anthropic's Small Business plugin includes one example question per phase, showing how Claude should point out gaps in a document you already have. In Phase 3, the example job post lacks an opening hook and a description of what success looks like in year one. In Phase 4, the example interview guide has no interview stage map and no debrief guide. In Phase 5, the example offer letter includes neither an at-will employment clause nor a legal review disclaimer. Each example then asks whether to add those parts or keep your current format or structure. The plugin does not provide legal or HR advice, and its README says outputs should be reviewed before use.